**What Reco's MCP server lets Claude query**

Reco's MCP (Model Context Protocol) server, offered as a connector in the Claude marketplace, lets users query live security data through Claude in plain language. The Reco listing names five kinds of data: threat alerts, posture issues, identities, OAuth grants and discovered agents. The data comes from the user's own Reco tenant, to which the server connects Claude directly.